Large language models looked like "the missing piece" to one manufacturing CEO when he saw their abilities in early 2024. The gap he meant dated from a goal his company adopted in 2022, which called for largely self-running plant processes that correct themselves toward a target. Data was not the shortfall, he said, and neither was discipline; the company had no engine that could interpret such complex data. This is the account David Humphreys gave Anthropic about TAMKO Building Products, the shingle maker he leads.